File contents, message batch results and skill version content on Claude Models on Google Cloud (Anthropic managed) are all reachable with read-only IAM permissions. `GET /v1/files/{file_id}/content` falls under `files.get`, `GET /v1/messages/batches/{message_batch_id}/results` under `messageBatches.get`, and `GET /v1/skills/{skill_id}/versions/{version}/content` under `skills.get`. An administrator who wants to show someone metadata alone should know that all three permissions arrive together with the narrowest predefined role, `roles/claude.viewer`.